**Q: I assumed changing the model name was enough to move our browser-clicking QA bot from Claude Haiku 4.5 to Claude Haiku 5.5. We call the Claude API directly. Wrong?**

For a bot built on computer use, the feature that lets Claude operate a computer interface, a name swap is not enough. On the Claude API, Claude Haiku 5.5 needs the `computer_toolset_20260801` toolset for computer use, so code written for Claude Haiku 4.5 has to switch to it. The same requirement applies on Google Cloud.

While you are editing the bot's requests, remove the other Claude Haiku 4.5 habits that break: `budget_tokens`, assistant prefill and non-default sampling parameters each return a 400 on Claude Haiku 5.5. On API version `2026-10-21`, sampling parameters are rejected at any value.